**Q: Which plan do we need to restrict Claude Tag to a list of approved Slack channels?**

You need an Enterprise plan, in addition to the general prerequisites for Claude Tag, the Claude app that works in Slack channels. The Enterprise plan has the setting that turns Claude on or off for an individual channel, and limiting Claude to approved channels depends on it. A healthcare organization uses that setting to keep Claude in channels approved as free of protected health information. Check your organization's policies too: Claude Tag isn't available in a Claude organization with Zero Data Retention, customer-managed encryption keys, or the HIPAA configuration applied to Claude Code (local mode) and Cowork (local mode).